# Troubleshooting: a refusal came back even though `fallbacks` was set

**Applies to:** server-side fallback on the Claude API, a beta feature (header `server-side-fallback-2026-07-01`) that retries a refused request on another model.

**Symptom:** The request included the `fallbacks` field, and the response is still a refusal.

**Where to look:** Read `stop_details` and `usage.iterations` in the response. Then check these causes, which run from most likely to least likely.

1. **The fallback model also declined.** A `fallback_message` entry shows that a fallback model ran. Rephrase the request.
2. **The fallback model had no capacity.** When `recommended_model` names a model, that model was rate limited or overloaded. Call it directly, or raise its rate limits.
3. **The refusal category is excluded.** Some categories are never retried by server-side fallback.
4. **`"default"` had nothing to offer.** With `fallbacks` set to `"default"`, the category might have no recommended model that you can access. If the requested model has permitted fallback models, try listing them by name in `fallbacks`.
5. **The request is on a message thread.** The API might skip a fallback model there. Sending the full conversation without a thread lets the request fall back to the skipped model.
6. **The request has a schema.** Some cases involving structured outputs or strict tool use get no fallback.
7. **A tool call was streaming.** A refusal that arrives while a tool-use block is open in a stream isn't retried. Retry the request yourself and redeem the fallback credit.